**Cursor, Devin, Factory and Augment Code**

Cursor, Devin, Factory and Augment Code all carry the Coding tools tag in Powered by Claude, the claude.com list of businesses that use Claude. Cursor is an AI-powered code editor built by Anysphere, offering code completion, generation and editing. Devin is an autonomous AI software engineer that can write, run and test code. Factory is building AI-powered software development agents that automate coding tasks. Augment Code provides AI-powered coding assistance and development tools with intelligent suggestions and automation.